**Porting per-step usage code from TypeScript to Python**

Code that reads token counts through `message.message.usage` and an ID through `message.message.id` follows the TypeScript Claude Agent SDK's layout. Python drops that extra level and puts both values on the message object itself, with the ID under a different name:

```python
print(message.message_id, message.usage)
```

The information is identical in the two languages. The Python type that carries `usage` and `message_id` as direct attributes is the `AssistantMessage` dataclass, which the SDK emits for each step of a `query()` call.